Halfway through analyzing weather station readings for a farming dashboard, Claude writes a cleaned file with the code execution tool. The turn pauses, the app resends the conversation, and the file is gone.

The Claude Messages API returns `stop_reason` `pause_turn` when its server-side tool loop reaches the iteration limit (default 10). If that paused response includes a `container`, which holds the turn's files, its ID has to go back in the next request. Leave it out and the API starts a new container, losing files from earlier in the turn. In Python, for a paused response that has a container:

```python
messages.append({"role": "assistant", "content": response.content})
continuation = client.messages.create(
    model="claude-opus-5-6",
    max_tokens=4096,
    messages=messages,
    tools=[{"type": "code_execution_20250825", "name": "code_execution"}],
    container=response.container.id,
)
```

Requests that enable Resumable Messages, a beta feature, continue a paused turn with its resumption token.